Destroying or replacing a protected resource with the Anthropic Terraform provider takes more than one apply. The first apply does nothing except switch the protection off. Only afterward do you carry out the destroy or the replacement. A replacement has one further step, which is to switch protection back on and apply. The argument that controls this is `deletion_protection`, set to `false` in the standalone first apply and restored at the end:

```hcl
deletion_protection = true
```